To learn whether the growth engine is working, Anthropic's Small Business plugin has Claude query all connected tools at once in a parallel batch, since "a serial run is a wait nobody sits through twice." The output gives a status for channel trend, funnel conversion, campaign return, product performance, and sentiment, with gaps shown as "n/a" so they stay visible. No owner sign-off is requested, as the step only reads data. This is the `growth-pulse` run that opens the `marketing-monday` skill as Step 1.